**Two odd results from my Claude Fable 5.1 tests: the research bot stopped searching, and the report writer ran out of tokens. Same model, different effort settings. Related?**

Both match known effort-specific behaviors of Claude Fable 5.1. Effort is the setting that trades off intelligence, latency, and cost.

Check whether the research bot runs at `low`. At that level the model calls search and retrieval tools less often and may answer from memory.

For the report writer, see whether effort is `xhigh` or `max`. At those two levels the model can think for longer before it begins a long deliverable, so the request may take a long time or hit `max_tokens`. Leave room for long outputs there, and compare both workloads with the default, `high`, in your evals.